**I added a GitHub repo as a plugin marketplace in claude.ai. How do I get its newest plugins? I assumed Claude Code's auto-update covered that.**

Claude Code's own marketplaces have a separate auto-update setting, so that isn't the control to use here. For a marketplace (a source of plugins) that you added in claude.ai, select **Check for updates** to pull the latest from it.

Because yours is a marketplace you added yourself from github.com, you have a second choice: turn on **Sync automatically**. After a new version syncs from the source, it arrives on your account with nothing to accept.

Marketplaces that your organization syncs are a third case, with a setting of their own.